**Models covered by `output-300k-2026-03-24`**

`output-300k-2026-03-24` is a beta header for the Message Batches API that lets a request produce up to 300k output tokens. Nine Claude models support it:

- Claude Haiku 5.5
- Claude Opus 5.5, Claude Opus 5, Claude Opus 4.8, Claude Opus 4.7, and Claude Opus 4.6
- Claude Sonnet 5.5, Claude Sonnet 5, and Claude Sonnet 4.6

The larger allowance applies to batch requests. On the synchronous Messages API, Claude Haiku 5.5 has a maximum output of 128K tokens.